# Worked Example: A 640x360 Raw Frame from the Zoom Meeting SDK on Linux

This example uses the Linux reference in the partner-built Zoom plugin (anthropics/knowledge-work-plugins) to follow one raw video frame from subscription to playback.

**Subscription.** Raw video is managed by `IZoomSDKRenderer`. An app chooses a resolution with `setRawDataResolution(ZoomSDKResolution)`, picking from `ZoomSDKResolution_90P`, `_180P`, `_360P`, `_720P` and `_1080P`. It then calls `subscribe(uint32_t userId, ZoomSDKRawDataType)`, and later `unSubscribe()`. All three return `SDKError`. `getResolution()` reports the `ZoomSDKResolution`, and `getSubscribeId()` gives the user ID as a `uint32_t`.

**Reading the frame.** Suppose a `YUVRawDataI420` object reports 640 from `GetStreamWidth()` and 360 from `GetStreamHeight()`, both `uint32_t` values. The format is YUV420 (I420), planar and contiguous, with no strides, so each plane's size follows from the dimensions:

| Plane | Accessor (`char*`) | Formula | Bytes |
|---|---|---|---|
| Y | `GetYBuffer()` | `width * height` | 230,400 |
| U | `GetUBuffer()` | `(width/2) * (height/2)` | 57,600 |
| V | `GetVBuffer()` | `(width/2) * (height/2)` | 57,600 |

The three planes add up to 345,600 bytes, which equals `width * height * 1.5`. The class also offers `GetBufferLen()` for the total buffer length (`uint32_t`), `GetAlphaBuffer()` for the alpha channel (`char*`) and `GetRotation()` for the rotation angle (`int`).

**Playback.** A raw file has no header, so the player must be told the format, with dimensions adjusted to match the output:

```bash
ffplay -video_size 640x360 -pixel_format yuv420p -f rawvideo video.yuv
```

Raw PCM audio needs the same treatment:

```bash
ffplay -f s16le -ar 32000 -ac 1 audio.pcm
```